A game studio's build script uploads a plugin that helps writers draft quest dialogue. Whenever the check on the upload seems stuck, the script sends the identical files again, hoping to shake it loose.

That retry should be removed. With the Plugins API on Claude Platform, when a version's `content_scan` is still `processing`, the same files should not be uploaded again. The right move is to leave the version in place and check its scan later.

The studio picks its own time limit for waiting, for example 15 minutes. Reaching the limit once means checking again later. If the scan still reads `processing` after the limit has been reached several times, the studio contacts support. Should a later read show a different result, the script acts on that result.